Legacy artifacts in Claude, which were made in a chat, don't display the "Share" button. They show "Publish" or "Share & copy link" in its place. Live artifacts are a separate category: they are Claude Cowork artifacts made before August 19, 2026. Live artifacts have sharing rules of their own, so the standard "Share" instructions for Claude artifacts shouldn't be assumed to describe them.